**`sshClientPath` in Claude Desktop on 3P**

`sshClientPath` is a managed-configuration key in Claude Desktop on 3P, shown in the app as "SSH client program". It takes a string and has been available since version 1.46388.1. The value is the absolute path to the OpenSSH `ssh` program that the app runs for SSH sessions in Code, the surface where Claude writes and runs code. When the key is unset, the app picks the first `ssh` on the user's PATH. The app never substitutes another `ssh` for the one named, so a missing program makes SSH sessions fail. Deliver the key only to devices that have the program.